**Where the delete happens decides what survives**

A university lecturer, Dr. Mensah, is pruning his list of recent conversations at the end of term. One entry holds the quiz drafts that Claude wrote, and a warning about files appears as he goes to remove it.

The entry is a thread in a Cowork project. Projects have threads when the organization deploys Claude Desktop with its own model provider and has turned on the project coordinator. Deleting a thread from anywhere other than its menu in the project, such as **Recents**, also deletes the files that Claude saved outside the user's folders. The app says so before it deletes them, which is the warning he sees.

To keep the drafts, he goes to the project and deletes the thread from its menu there. The files then stay with the project, in a folder named after the thread.